In a tool that writes release changelogs through the Claude API, one agent farms out each repository to helper agents and then merges their notes. The developer swapped the top agent's model several times, never touching the helpers, and wonders what is left to try. A measured latency search, which weighs many setups on the project's eval of scored tasks, treats subagents' model and effort as a separate axis. That axis is searched the same way as the main model's: the current-generation models the account can call, at the effort levels each accepts. The cost limit per task is not split up by agent. It applies to the whole configuration, so the main agent and its subagents are judged against the limit together.